**`AuthSettings.model_validate` and the issuer string**

`AuthSettings.model_validate({...})` builds the authorization settings of a Model Context Protocol (MCP) Python SDK server while leaving the issuer string exactly as written. The issuer is the authorization server's identifier, and it is compared character by character. Wrapping it as `AnyHttpUrl(ISSUER)` would append a trailing slash, so the stored value would differ from the original.

```python
ISSUER = "https://auth.example.com"

auth = AuthSettings.model_validate(
    {
        "issuer_url": ISSUER,
        "resource_server_url": "http://localhost:3000/mcp",
        "required_scopes": ["mcp:tools"],
        "validate_token_resource": True,
    }
)
```